**Authentication comes first in an MCP server for Claude**

Authentication, meaning how a server lets Claude in, is a decision to settle before writing any tool code for a Model Context Protocol (MCP) server that people will use in Claude. One caution applies to OAuth: Claude's OAuth client differs from the generic MCP specification in a few places. A developer using OAuth therefore checks the specification version, client registration, redirect URI, and token refresh against Claude's client.